**We're only in shadow mode with Inference hooks, but uploads seem to pause. Is something misconfigured?**

Probably not. If file checks are on, every checked upload waits for your AI security server's verdict, and that holds in shadow mode just as it does under enforcement.

A second kind of verdict works the same way. With **Validate tool calls** turned on, a response that produces a tool call frame (the request asking your server whether the tool calls may run) waits for its verdict in shadow mode too. So a Claude Enterprise organization running in shadow mode still feels the server's round trip on checked uploads and on tool calls, and a faster server shortens both waits.